**Q: I'm filling in the environment for the AI chatbot in the Zoom plugin. My impression is that the model key can be either an Anthropic one or an OpenAI one. Have I got that right, and what port does the server use?**

You have it right. In the Zoom plugin's "AI-Powered Team Chat Bot with LLM Integration" use case, found in the anthropics/knowledge-work-plugins repository, the LLM (large language model) integration is configured with `ANTHROPIC_API_KEY`, and a comment names `OPENAI_API_KEY` as the alternative. The server is set to port 4000:

```bash
# LLM Integration
ANTHROPIC_API_KEY=    # or OPENAI_API_KEY

# Server
PORT=4000
```

The sample LLM code in that use case takes the Anthropic route, creating its client with `new Anthropic({ apiKey: process.env.ANTHROPIC_API_KEY })`.